**The `daily_summary` example handler**

`daily_summary` is the id of an example `scheduled_time` listener, named "Daily Morning Summary", in the email-agent demo of `anthropics/claude-agent-sdk-demos`. Listeners there are TypeScript scripts triggered by events, and `scheduled_time` is the cron-based event. This handler types its first parameter as `{ timestamp: Date }`, formats the date with `toDateString()`, and shows the user a greeting through `context.notify` without passing any options.

```typescript
export async function handler(data: { timestamp: Date }, context: ListenerContext): Promise<void> {
  await context.notify(`Good morning! Daily summary for ${data.timestamp.toDateString()}`);
}
```